After the deductible, a claim pays nothing, and a workshop instructor's students argue that this makes it a denial. She settles it with step 9.10 of the fictional Acme Insurance manual in desk_agent, an eval in the anthropics/claude-cookbooks repository. The first row that applies wins:

1. Step 9.1, 9.2 or 9.3 (coverage in force, exclusions, responding coverage) ends the claim: DENY, report 0.
2. Fraud score of 6 or more, or any 5.2 mandatory trigger: FRAUD (SIU referral, no payment), report 0.
3. Score of 3 to 5: SUPERVISOR.
4. Gross indemnity (the total before the deductible) above the handling adjuster's indemnity authority (6.1): SUPERVISOR.
5. Otherwise: APPROVE.

SUPERVISOR and APPROVE report the amount payable, the total after the deductible. The students are wrong: an amount payable of $0 is still APPROVE or SUPERVISOR, not DENY.